The model can be a supported one such as `claude-opus-5-6`, and a request that answers a tool call with `status: "running"` can still be rejected with a 400 error. An organization setting is one cause. Requests with a running result, a late result (a further `tool_result` for an already answered call) or the `wait` tool all fail this way for an organization with HIPAA readiness enabled, because async tools on the Claude Messages API aren't available to it.